Wrapping the script in a service is the step that both Claude ticket routing architectures have in common. The script is the code that classifies support tickets with Claude. In a push-based integration, the support ticket system sends webhook events to your routing service. In a pull-based integration, your code pulls the latest tickets on a schedule. Picking one design over the other does not remove the need for the service.